Aiko markets a software training webinar. So far she has asked for a single piece of writing, and she still checks registrations herself and worries about the number alone.

With Claude Duet, a proactive agent, her request can grow in three stages, from one ask to a routine to a long-standing goal:

- **A task:** "Write the webinar invite."
- **A routine:** "Send me the sign-up count each morning."
- **A goal:** "Help me get 200 webinar sign-ups by May 6. Draft a plan for the materials, promotion, and follow-up. Check the count each morning, and if it's low, work out what to try next."

The third version names a number and a date, so Claude Duet knows what success looks like and can plan and adjust toward it.